Members of a Team or Enterprise organization sometimes find no sign of Claude Design, Claude's tool for prototypes and mockups, anywhere they work with Claude. The remedy is to ask an owner of the organization to turn it on. The owner finds the setting under Organization settings > Artifacts.